At a museum, a backup helper bundles exhibit catalogues into archives using shell commands that Claude requests. The shell runs under a restricted account, so one night a command reaches for a file in the root user's folder and is refused.

The restricted account is correct: a session for the Claude API's bash tool (`bash_20250124`) should run as the least-privileged user that can do the work. What remains is telling Claude about the refusal. The application, which executes the commands, returns a `tool_result` block in a `user` message with the shell's own wording as `content` and `"is_error": true` to mark the call as failed:

```json
{
  "role": "user",
  "content": [
    {
      "type": "tool_result",
      "tool_use_id": "toolu_01A09q90qw90lq917835lq9",
      "content": "bash: /root/sensitive-file: Permission denied",
      "is_error": true
    }
  ]
}
```

Here `tool_use_id` points back to the `tool_use` block in which Claude asked for the command.